**I've got access to the Usage and Cost Analytics API for our Claude organization. What questions will the data actually settle?**

A measured profile answers four directly:

1. Your real cache hit rate, from `cache_read_input_tokens` compared with uncached input (`uncached_input_tokens`).
2. How much traffic already runs on the batch tier.
3. The balance between input and output.
4. Where spend concentrates by model, API key and workspace.

The data comes from `GET /v1/organizations/analytics/usage` and `GET /v1/organizations/analytics/cost`. In a Claude Enterprise organization, the batch share and the per-key and per-workspace views are unavailable, because reports there can't be split by service tier, key or workspace.